**Q: Any way to change which parts of Claude Desktop our MCP lists get enforced in?**

Yes, with the `desktopMcpServersListScope` setting. It determines where the managed allowlist (`allowedMcpServers`) and denylist (`deniedMcpServers`) apply to MCP servers that users add to Claude Desktop.

Without it, Claude Desktop v5.1231.0 or later checks both lists in local Code tab sessions and skips Chat and Cowork. The setting gives you two adjustments. You can have `claude_desktop_config.json` servers checked in Chat and Cowork as well, or you can have local Code tab sessions apply only the denylist. Deliver `desktopMcpServersListScope` from a managed settings source, since those are the only sources it works from.